After six months of trying out integrations, a technical writer named Ingrid has lost track of which outside tools Claude Code is wired to. She has been opening configuration files and reading JSON to work it out.

Claude Code has commands for managing configured MCP servers, the Model Context Protocol connections that give it access to tools, databases, and APIs:

```bash
# List all configured servers
claude mcp list

# Get details for a specific server
claude mcp get notion

# Remove a server
claude mcp remove notion
```

Ingrid starts with `claude mcp list` to see what she has, runs `claude mcp get <name>` on the entries she doesn't recognize, and clears out old ones with `claude mcp remove <name>`. When she is already inside a Claude Code session, she types `/mcp` to check server status there.